Two teams at an insurance-software vendor run the Claude Enterprise MCP tunnel stack, one on Kubernetes with Helm and one on Docker Compose. Both must point the stack's proxy, `mcp-proxy`, at a claims MCP server whose certificate comes from the company's own certificate authority (CA), and they are writing one shared runbook.

The fields are the same for both, but the location and the mount differ.

With Helm, the proxy fields sit under `gateway.config` in `values.yaml`, and the CA bundle gets into the container through `gateway.extraVolumes` and `gateway.extraVolumeMounts`:

```yaml
gateway:
  config:
    routes:
      claims: https://claims.internal:8443
    upstream:
      tls:
        ca_file: /etc/claims-ca/ca.pem
```

With Docker Compose, the fields belong in `config/mcp-proxy.yaml`, and the bundle is supplied as a read-only bind mount on the `mcp-proxy` service. In either deployment, `upstream.tls.ca_file` names the path of the mounted bundle.